**Can two child organizations share one `axt-verify` state file if the same parent key covers both?**

They can't. Every organization has its own Access Transparency transparency log (in beta), so with a parent-organization key you run one copy of `axt-verify` for each child organization. Each copy gets its own `--org` value and its own `--state` file:

```bash
export ANTHROPIC_COMPLIANCE_ACCESS_KEY="<your Compliance Access Key>"

axt-verify --org <child A UUID> \
  --state /var/lib/axt-verify/<child A UUID>.state \
  run

axt-verify --org <child B UUID> \
  --state /var/lib/axt-verify/<child B UUID>.state \
  run
```

`axt-verify` derives the expected origin of the log from `--org`, and the state file holds the checkpoint saved for that log. Take each child's UUID from the Claude Console, not from the Compliance API responses you are verifying.